A freelance translator hears from a colleague that she now asks an AI assistant about her invoices. He keeps his accounts on the same platform and wants to know whether the option is open to him, and whether his part-time assistant would see more than she does today.

Two conditions govern access to the Pennylane connector for Claude. The first concerns the subscription: access is limited to Pennylane's paid plans, Essentiel and above. The translator should check which plan he is on, since anything below Essentiel doesn't qualify. The second concerns the person: access is limited to each user's existing permissions. When his assistant signs in, Claude can read only the data that she can already see in Pennylane, and using the connector adds nothing to those rights.